A finance team planning for Claude spend through a cloud marketplace should expect to pay after the usage occurs, on a monthly invoice, with no credit balance to fund ahead of time. Metering runs more often than invoicing, once per hour, and the metered figures exclude tax, which AWS Marketplace or Azure Marketplace handles. These terms describe the arrears-only, postpaid model that applies to Claude in Microsoft Foundry and to Claude Platform on AWS.